A tester opens a colleague's meeting-poll app in an ordinary browser tab and gets an error where the interface should be. He wonders whether the build is broken.

According to the zoom-apps-sdk skill in the partner-built Zoom plugin for Claude, the Zoom Apps SDK only functions inside the Zoom client. In a regular browser `window.zoomSdk` exists, but `sdk.config()`, the initialization call, throws an error. The skill advises always using try/catch with a fallback UI, and adding a 3-second timeout in case the SDK hangs:

```javascript
let sdk = window.zoomSdk;

async function init() {
  try {
    await sdk.config({
      capabilities: ['shareApp', 'getMeetingContext', 'getUserContext'],
      version: '0.16'
    });
  } catch (error) {
    showDemoMode();
  }
}

function showDemoMode() {
  document.body.innerHTML = '<h1>Preview Mode</h1><p>Open this app inside Zoom to use.</p>';
}

document.addEventListener('DOMContentLoaded', () => {
  init();
  setTimeout(() => { if (!sdk) showDemoMode(); }, 3000);
});
```